**The pod has its token; what comes next?**

Projecting a token into an EKS pod covers the cluster side of Workload Identity Federation. Before the Claude API will exchange that token, the cluster's issuer must be registered, an Anthropic service account must exist, and a federation rule must connect the two. You can supply these values to the Admin API, or enter identical values in a guided flow in the Claude Console. That flow starts at `platform.claude.com/keys/workload-identity`, where **Connect workload** leads to the **AWS** tile.